Making `null` the default, and requiring any positive value to carry proof such as a span of note text or a validated code, is how Anthropic's clinical-note-extract skill answers one tendency: the extracting model favors a confident answer over an honest null. The skill's `failure-modes.md` traces three of its cataloged failures to that single root cause, namely required-field fabrication (2), fabricated terminology codes (3) and parametric-knowledge leakage (4).